A volunteer who maintains a neighborhood association's React Native app is deciding whether the screen for joining monthly Zoom meetings needs a password box at all. He has seen that the join call does not force one. The Zoom plugin, a partner-built Claude plugin in the anthropics/knowledge-work-plugins repository, answers this in its React Native join-meeting example for `@zoom/meetingsdk-react-native`. Its note reads: "`password` is optional in API shape, but may be mandatory by meeting settings." The `joinMeeting` method accepts an object without that field, yet a particular meeting's settings can still require it. Keeping the box lets him pass a password for meetings that need one, as the example does with a placeholder value:

```tsx
import { useZoom } from '@zoom/meetingsdk-react-native';

const zoom = useZoom();

await zoom.joinMeeting({
  userName: 'participant-name',
  meetingNumber: '123456789',
  password: 'meeting-password',
  userType: 1,
});
```